A museum's audio-guide agent behaves differently in staging and in production. Staging runs the `ant` CLI worker, production builds its worker in Go, and only production picks up the faster note-saving schedule the team chose.

That split is expected in Claude Managed Agents (beta) self-hosted sandboxes. A worker is the process that downloads memory stores into the sandbox and syncs the agent's changes back. Its two memory options belong to the SDK class `EnvironmentWorker` and are set where the worker is constructed, whether that is an always-on worker or a webhook handler. In Go they are `MemorySyncInterval` and `MemorySyncDeletions`.

The `ant` CLI worker always uses the defaults: a 15-second interval, with deletions enabled. For staging to match production, it needs an `EnvironmentWorker` from the Python, TypeScript, or Go SDK, constructed with the same two values.